break-trace, a skill in the GL Reconciler plugin of Anthropic's `anthropics/financial-services` repository, works on one reconciliation break at a time. A break is a mismatch between general ledger (GL) and subledger records. The skill's description says "Use after gl-recon has classified a break." Its input is a single break row holding five things: the key, the GL values, the subledger values, the bucket and the likely cause.